Analysts at a market research agency often reopen months-old Claude Desktop sessions to reuse their work. Their administrator, Farah, has kept those idle sessions alive with one switch that is being retired, and she needs a safe order of steps.

The switch is `sessionRetentionHold`, deprecated in Claude Desktop v4.16336.0 (2026-11-03). That release and later ignore it from 12:00 PM PT on December 17, 2026, when retention periods permanently delete what it kept. Farah proceeds like this:

1. Set all three retention periods to 3650 days in the configuration that sets them. With a configuration server or the Enterprise Admin Console, they go there, not in the device profile.
2. Do the same in each per-group policy that sets one of the periods.
3. Wait until devices have the new periods.
4. Remove `sessionRetentionHold`.